Look back at your deployment's history before you start a new release of self-hosted Claude Managed Agents. Was the encryption key ever rotated over concern that it had leaked? If the answer is yes, there is one more task once the database backup is made and before the new release starts: replace the signing key. The condition covers any such rotation in the past, and it applies to Kubernetes deployments as well as Docker Compose ones.